`git.safeDirectories` is an option of Anthropic Sandbox Runtime (srt) that lists directories git should treat as `safe.directory` inside the sandbox, where the working tree is owned by another user. One example is the repository top level when the command runs from a subdirectory. The list is injected through `GIT_CONFIG_*` environment variables. It grants no write access of its own.